To tell the Anthropic Terraform provider which workspace to act in on Claude Models on Google Cloud (Anthropic managed) or Claude Platform on AWS, set `workspace_id` in the provider block. These platforms use it where a Claude API provider block would set `organization_id`. Create the workspace first, because it must exist before `terraform plan` runs. If the goal is instead to control what the cloud credentials are able to reach, look at the cloud's IAM, since `workspace_id` doesn't decide that.